# CRC Validation and Signature Verification Compared

The Express.js webhook server example in the Zoom plugin, part of Anthropic's knowledge-work-plugins repository, uses HMAC-SHA256 for two separate jobs. Both are keyed by the same webhook secret token, which comes from the Zoom app's Feature page and is read from the environment variable `ZOOM_WEBHOOK_SECRET` into `WEBHOOK_SECRET_TOKEN`. Both produce a hex digest. They differ in when they run, what they hash and what happens to the result.

| | CRC (Challenge-Response Check) | Signature verification |
|---|---|---|
| When it runs | Zoom sends a validation request after a webhook URL is added or changed | On events other than `endpoint.url_validation` |
| Input | `payload.plainToken` from the JSON body | The message `v0:{timestamp}:{body}` |
| Use of the hash | Returned to Zoom as `encryptedToken` | Prefixed with `v0=` and compared with the `x-zm-signature` header |

**CRC.** The validation request is a POST whose body holds `event: "endpoint.url_validation"`, a `payload.plainToken` and an `event_ts` timestamp. The server has 3 seconds to answer with status 200 and JSON that carries both `plainToken` and `encryptedToken`:

```javascript
const encryptedToken = crypto
  .createHmac('sha256', WEBHOOK_SECRET_TOKEN)
  .update(plainToken)
  .digest('hex');
```

**Signature.** Here the timestamp comes from the `x-zm-request-timestamp` header, and the example serializes the parsed body with `JSON.stringify`:

```javascript
const message = `v0:${timestamp}:${JSON.stringify(req.body)}`;

const hashForVerify = crypto
  .createHmac('sha256', WEBHOOK_SECRET_TOKEN)
  .update(message)
  .digest('hex');

const computedSignature = `v0=${hashForVerify}`;

return signature === computedSignature;
```

In CRC the server sends its hash back in the response, with no prefix. In signature verification the server keeps its hash, adds `v0=` and does the comparison itself.